**Q: Where does the ai-governance-legal plugin keep what it learns about my team, and can I change it afterward?**

Everything lives in one config directory:

```
~/.claude/plugins/config/claude-for-legal/ai-governance-legal/
```

The plugin, part of Anthropic's claude-for-legal GitHub repository, maintains four things there: your practice profile (governance tiers, red lines and policy commitments), a use-case registry, impact assessments and vendor AI reviews. What it learns about how you work, meaning your practice, your risk calibration and your house conventions, goes into a plain-text file that the plugin reads every time. As for changes, the orientation given during its cold-start interview says: "Everything you answer can be changed later."